Customers of a custom cake shop chat at length about tiers, fillings and delivery dates. The shop's developer has let the pricing guidance for Claude grow to many pages, reasoning that it only gets read when price comes up.

That guidance is an Agent Skill on Claude Platform, and it is true that Claude reads the Skill's `SKILL.md` only when the Skill becomes relevant. Length still has a cost. The context window is a public good, and the Skill shares it with everything else Claude needs: the system prompt, the conversation history, the metadata of other Skills and the actual request.

Once Claude loads `SKILL.md`, every token in it competes with that other context, including the long exchange about tiers and fillings. The developer should therefore keep the pricing file concise even though it loads on demand.